Omar, a plant scientist, has a folder of experiments that all feel incremental and no wording in mind for asking Claude to stretch them. The "Think more ambitiously" exercise in the Claude Academy course AI Fluency for Scientists (beta) supplies the wording. He goes to his course chat and sends this prompt, which lets Claude choose the experiment and asks for three versions:

```
Pick one of my experiments from my folder and walk me through how I can think more ambitiously here.

Give me three versions, each ambitious in a different way:
- Altitude: what outcome is this really for, and what would going after that outcome directly look like?
- Depth: what would the most thorough version look like, done as the best person in the world would do it?
- Range: which other fields' methods would change what's possible here?
```